**`ANTHROPIC_MODEL` for a Sonnet 5 primary model on Agent Platform**

`ANTHROPIC_MODEL` sets Claude Code's primary model, and giving it the full Sonnet 5 model ID makes Sonnet 5 the primary model on Google Cloud's Agent Platform, formerly Vertex AI. The choice affects cost. Opus models are priced higher per token than Sonnet models, and a deployment that pins no primary model is billed at the Opus rate.

```bash
export ANTHROPIC_MODEL='claude-sonnet-5'
```